The Corp Dev reference in the S&P Global tear-sheet skill lays out a query plan of six steps for profiling an acquisition target: (1) target profile, (2) financials, (3) segments and customers, (4) relationships and competitive landscape, (5) valuation and peers, and (6) ownership, data permitting. These queries are where Claude starts. When results come back incomplete, the reference tells Claude to break the queries apart and follow up.